**How beta user profiles changed in the Python SDK in September 2026**

Code that relied on `relationship` in beta user profiles was affected on 2026-09-01, when version 1.3.0 of the Anthropic Python SDK removed it in favor of `access_type`; that release also introduced `external_user_onboarded_at`. On 2026-09-10, version 1.5.0 brought a new beta value, `user-profiles-2026-09-04`, and the field `external_user_details`. Passing a workspace ID to user profiles methods became possible on 2026-09-15 in version 1.6.0, through the parameter `workspace_id`.